Jonas is writing a nightly export of his organization's federation rules. He tried counting upward with `page=2` and `page=3`, as he does with another vendor's service, and he is unsure how to tell when he has reached the end.

List Federation Rules in the Claude API (`GET /v1/organizations/federation_rules`, beta organization API) pages with an opaque cursor, a string that you copy from a response instead of constructing. Each response includes `next_page`. Jonas passes that value as the optional `page` query parameter of the following request, and he stops when `next_page` is null, which means no more results exist.

```bash
curl -G https://api.anthropic.com/v1/organizations/federation_rules \
    --data-urlencode "page=$NEXT_PAGE" \
    -H 'anthropic-version: 2026-10-21' \
    -H "Authorization: Bearer $ORG_ADMIN_TOKEN"
```

Every request needs an OAuth access token with the `org:admin` scope, not an Admin API key.